**Q: One of our machines runs an older Claude Code, and at startup all it prints is `ENOSPC: no space left on device, mkdir '/tmp/claude-501'`. Is that some different bug from the "could not be created" message I've seen elsewhere?**

It's the same problem in older wording. Before v2.1.309, Claude Code printed only the operating system's error text when the volume for its temp directory was full or your disk quota was used up. Later versions explain the failure in their own words.

The fixes carry over on macOS and Linux. Free space on that volume (for a used-up quota, delete your own files there that you no longer need), or set the `CLAUDE_CODE_TMPDIR` environment variable to a directory you control. Then start Claude Code again.